# Worked example: reattaching from the shell after a terminal host dies in Claude Code

A developer has two rows in Claude Code's agent view: a background session holding a conversation, and a row running a shell command. Each terminal runs in a host process under the background service, and both host processes have died while the service still held their connections.

**The conversation.** She runs `claude attach <id>` for the first row. The session isn't marked failed yet, so the command prints the cause and exits:

```text
Couldn't attach to <id> — This session's terminal host process died (the conversation is saved) — run `claude attach <id>` again to restart it on a fresh host.
```

She repeats `claude attach <id>`. This time Claude Code prints `Session <id>'s terminal host died — restarting it on a fresh one…` and reopens the session with its conversation intact.

One attempt is enough when the session is already marked failed for a dead host, because `claude attach` restarts such a session directly. On Linux and WSL the background service applies that mark itself: it checks each host process every few seconds and fails the session when the process has exited without its connection closing. The row then reads `terminal host process died — press Enter to restart`.

**The shell command.** The second row shows different text: `terminal host process died — its output is gone; the command was not run again`. Trying `claude attach` on it prints:

```text
This command's terminal host process died — its output is gone and the command was not run again
```

Neither `claude attach` nor `Enter` restarts this row, and Claude Code never reruns the command on her behalf. She dispatches the command again to rerun it.